The Adspirer Ads & Performance Marketing Agent, a plugin on the Claude marketplace, lets users create ad campaigns through conversation rather than through dashboards, according to its listing. A user states an objective, and Adspirer turns it into well-structured campaigns. The example objective given in the listing is "more demos under a $50 cost-per-lead."